Checking a Tumblr post for alt text, transcripts, accessible structure, contextual tags and applicable mature-content labels is the job of one skill in a Claude marketplace plugin. The check covers both text and media. The listing for the "Tumblr Posts Skills - Automations.app" plugin, which describes 14 Agent Skills in total, gives this reviewing skill the name tumblr-accessibility-review.